Should a team keep its battle-tested monolith, or break that single large application into microservices, smaller separate services? Should engineers keep the lights on, or spend their time migrating the codebase to Python or Java? Should legacy systems be maintained or upgraded? These three questions make up the set of decisions that, in Anthropic's framing, IT and engineering organizations face. Anthropic presents them at the start of The Code Modernization Playbook.